**Getting started after installing Claude for Small Business**

Once the Claude for Small Business plugin is installed, the next step is onboarding, during which Claude learns about the owner's business and helps get the owner's tools connected. There are two ways to begin. The owner can tell Claude "set me up" in ordinary words, or can run the command built for this purpose, which is `/smb-onboard`.